The total delivery timeout for Claude API OpenTelemetry span export is 10 seconds, and any resend counts against that same budget. Two shorter limits apply to each request within a delivery: the OTLP endpoint has 5 seconds to complete the TLS handshake, and it has 5 seconds to send the response headers.